**Making the MCP Apps skill available in every Claude Code project**

To have Claude Code able to scaffold MCP Apps (interactive UI applications for the Model Context Protocol) in all of your projects, copy the `create-mcp-app` skill from a clone of `https://github.com/modelcontextprotocol/ext-apps.git` into the global location. Windows users run this in PowerShell:

```powershell
Copy-Item -Recurse ext-apps\plugins\mcp-apps\skills\create-mcp-app $env:USERPROFILE\.claude\skills\create-mcp-app
```

On macOS or Linux the equivalent is:

```bash
cp -r ext-apps/plugins/mcp-apps/skills/create-mcp-app ~/.claude/skills/create-mcp-app
```

The destination is Claude Code's global skills directory, `%USERPROFILE%\.claude\skills\` on Windows and `~/.claude/skills/` on macOS and Linux.